A turn in progress gets to finish, tool calls included, before the Claude SDK tool runner asks for a summary. The runner then issues the on-demand compaction request and swaps its history for the message that comes back. One setup step is yours: pass the beta `compact-2026-09-04` when creating the runner, which won't supply it. The method that schedules all this is `compactBeforeNextTurn()` in TypeScript, Java and PHP, `CompactBeforeNextTurn()` in C# and Go, `compact_before_next_turn` in Ruby, and `compact_before_next_turn()` in Python.

```typescript
runner.compactBeforeNextTurn();
```